**Q: Does paying for Claude Fable 5.2 get me a bigger context window or fresher knowledge than Opus 5.6 or Sonnet 5.6?**

Neither. Claude Fable 5.2, Claude Opus 5.6 and Claude Sonnet 5.6 all share a 1M-token context window, a 128K max output, and adaptive thinking that is always on. They differ in these ways:

- Claude Fable 5.2: $8 input / $40 output per MTok, default effort `high`, knowledge cutoff Jun 2026
- Claude Opus 5.6: $4 / $20 per MTok, default effort `medium`, knowledge cutoff Oct 2026
- Claude Sonnet 5.6: $2 / $10 per MTok, default effort `medium`, knowledge cutoff Oct 2026

The most expensive of the three, Claude Fable 5.2, actually has the earliest reliable knowledge cutoff. The default effort values are those of the Claude API.